**Textbook passage: typed rows in Compliance API effective settings**

Some APIs return settings as one flat object with a key per option. The effective organization settings endpoint of the Claude Compliance API uses a list instead. Its response has the top-level `type` `effective_organization_settings` and a `settings` array in which every element is a row with three fields: `name`, `type`, and `value`. The row's `type` announces the shape of `value` and takes one of five forms: `boolean`, `integer`, `string_list`, `provisioning_mode`, or `data_retention`. A parser should branch on `type` before it touches `value`.

Three rows show how much the shapes differ:

```json
[
  {"name": "content_redaction_enabled", "type": "boolean", "value": true},
  {"name": "ip_allowlist_ip_ranges", "type": "string_list", "value": ["10.0.0.0/8", "203.0.113.0/24"]},
  {"name": "data_retention_periods", "type": "data_retention",
   "value": {"chat": {"type": "fixed", "timescale": "day", "duration": 90}}}
]
```

The first value is a plain flag for content redaction. The second is a list of IP ranges. The third is a nested object stating that chats are retained for a fixed period of 90 days. The inner `"type": "fixed"` belongs to the retention value and is separate from the row's own `type`.

The list has no guaranteed membership. When Anthropic policy controls a setting, or the setting is unavailable to the organization, the row is dropped, so two organizations can return different rows. An absent row carries one meaning: this organization's administrators cannot control the setting. It does not say that the setting is off.

Beside `settings`, the response identifies its subject with `organization_id`, written as a bare UUID such as `91012d09-e48b-438e-a489-1bebfd8fa6f9`. That value equals the `uuid` field in the Compliance API organizations list. It differs in form from the `organization_id` on Activity Feed, chat, and project records, which is prefixed with `org_`.